**My understanding is that the cold-call-prep wrap-up goes beyond scoring and tells you what to review and which questions will probably come first. Is that accurate?**

Yes. In the Law Student plugin of Anthropic's claude-for-legal repository, the summary template that ends a `cold-call-prep` drill has two forward-looking parts. Under the heading "Before class tomorrow" it lists specific things to re-check, such as facts the student got wrong or a rule they couldn't state. Under "Questions likely to come up in class" it gives the top 3 questions, chosen as the ones the professor is most likely to lead with. Those three are predictions, and the skill itself cautions that the actual cold-call can go anywhere.